Salesforce in Claude is a plugin from Anthropic that is aimed at sellers. With it, a seller can research companies, prepare for calls, review pipeline and draft updates to the CRM, the customer relationship management system that holds account records. Anthropic introduced the plugin in an article titled "Bringing Salesforce into Claude."